**Q: Comparing models "out of the box" on a coding eval. Same effort level everywhere if I leave it unset, right?**

No. Effort is the setting that trades cost for intelligence on a request, and its default depends on the model. In the runs on Anthropic's internal agentic-coding benchmark of 370 repository tasks, the defaults were:

- Claude Opus 5.5: `medium`
- Claude Sonnet 5.5: `high`
- Claude Fable 5.1: `high`
- Claude Fable 5.2: `high` on the Messages API

So an out-of-the-box comparison of Claude Opus 5.5 and Claude Sonnet 5.5 puts `medium` against `high`. If you want the effort label to match across models, set it explicitly on each one. If you want to see what each model does with no tuning, leave it unset and record which default applied.